Picking a different model or adjusting the number will not rescue a request that carries `top_k`, `top_p` or `temperature` on the newer of two Claude API versions, because every model there answers with a 400 validation error. Only removing the parameter works. If a value like `temperature` 0.5 fails in this way, check which API version the request uses: the rejection across all models belongs to version `2026-10-21`.